Suppose a team using Claude Code needs to be sure that Claude never pushes to the main branch. Writing "never push to main" as an instruction only means hoping that Claude reads and respects it, and Claude will do so most of the time, not always. Guidance and hard limits are two separate jobs with two separate tools. The hard limit goes into a pre-tool-use hook, code that executes ahead of Claude's action and is able to stop it. The CLAUDE.md instruction file keeps the softer conventions.